The Zoho PageSense MCP connector on the Claude marketplace, which its listing says lets AI assistants analyze and optimize website experiences using natural language, provides four tools. Their names are:

```
ZohoMCP_executeTool
ZohoMCP_getFeatures
ZohoMCP_getSchema
ZohoMCP_listTools
```

Each of the four names begins with the prefix `ZohoMCP_`.